What happens to a Claude API call that must leave the sandbox when the agent depends on its answer mid-session? The call moves to code that your application runs, where the application also checks the input it is given. In Claude Managed Agents (beta), the mechanism for this when migrating out of a `limited` cloud sandbox is a custom tool, and it should be a narrow one.